**What does the skeleton of a Claude Code mod's JavaScript file look like, and how do I stop a hook from firing for everything?**

The file exports a function called `register`, which receives `on`. Each call to `on` attaches a hook to an event name. To narrow a hook, pass a filter object, called a matcher, as the second argument, between the event name and the function:

```javascript
export function register(on) {
  // No filter
  on('session.start', async ($, e, next) => {
    return next(e)
  })

  // Only for the /hello-tabs command
  on('command.run', { command: 'hello-tabs' }, async ($) => {
    return {}
  })

  // Only for panes
  on('ui.render', { component: 'Pane' }, async ($, e, next) => {
    return next(e)
  })
}
```

The filter is optional, as the `session.start` hook shows.